Hiro, who writes tools for a night-shift warehouse team, needs his inventory panel to learn about its surroundings when it starts. It also has to react when a worker switches to dark mode halfway through a conversation.

An MCP app widget gets this from the host context, through two members of the `App` class in `@modelcontextprotocol/ext-apps`. `app.getHostContext()` reads the context, and the messaging reference in Anthropic's `build-mcp-app` skill says to call it after `connect()`. `app.onhostcontextchanged = (ctx) => {...}` subscribes to live updates, such as the user toggling dark mode or expanding to fullscreen.

```js
const applyTheme = (t) =>
  document.documentElement.classList.toggle("dark", t === "dark");

app.onhostcontextchanged = (ctx) => applyTheme(ctx.theme);
await app.connect();
applyTheme(app.getHostContext()?.theme);
```

The last line handles the starting state, and the handler covers later changes.